The datapack-builder skill in Anthropic's investment-banking plugin (financial-services repository) defines what goes into a data pack's executive summary during Phase 6, Final Delivery. The summary includes a company overview of 2-3 sentences on business model, products/services and geography. It also has key financial metrics in table format (revenue, EBITDA and growth rates), 3-5 investment highlights describing key strengths or opportunities, a brief account of notable risks or considerations, and transaction context if applicable.